**Switching a shell agent from Opus to Haiku**

An agent running on `claude-opus-5-6` that has Claude ask for shell commands can move to `claude-haiku-5-5` or `claude-haiku-4-5-20251001` and keep that ability. Sonnet is an option as well, through `claude-sonnet-5-6`, `claude-sonnet-5-5`, `claude-sonnet-5` or `claude-sonnet-4-6`. Staying within Opus, the other choices are `claude-opus-5-5`, `claude-opus-5`, `claude-opus-4-8`, `claude-opus-4-7`, `claude-opus-4-6` and `claude-opus-4-5-20251101`. Every model named here supports the Claude API bash tool, current version `bash_20250124`.